**I'm reviewing a pull request for an MCP server on TypeScript SDK v2. What patterns should I reject?**

The SDK v2 guide in the mcp-builder skill of Anthropic's anthropics/skills repository lists five things that a v2 server must not contain:

- Imports from `@modelcontextprotocol/sdk/...`, the v1 package.
- Raw-shape schemas such as `inputSchema: { q: z.string() }`.
- Zod 3 or `zod/v3`.
- Hand-wired `StreamableHTTPServerTransport` instances.
- A shared `McpServer` instance returned from the `createServer()` factory, meaning one created at module scope and reused across HTTP requests.

The last one is easy to miss. The guide notes that a shared instance passes manual tests, which send one request at a time, but a request arriving while another is being served fails with `-32603` "Internal server error".